**The programmatic-first preference in eval grading**

Programmatic-first grading means that, in an eval of a Claude app, a check written in code wins wherever such a check exists. The alternative is an LLM judge, a model asked to grade outputs against a rubric. Judges of this kind are convenient and usually give reasonable grades. They have two weaknesses, though: they can be gamed, and they can fixate on surface features of an output. A judge remains an option for qualities that no programmatic check covers.